Nadia has finished fourteen interviews with teachers about a grading app, and a pile of survey responses sits beside them. The roadmap meeting is on Friday, and she must say what matters most.

The `/research-synthesis` command in Anthropic's Design plugin, part of the knowledge-work-plugins repository, handles this step. She runs:

```
/research-synthesis
```

She can then upload interview transcripts, survey results or usability test notes, and the command returns themes, insights and prioritized recommendations.

No integration is required, because pasting transcripts is enough for standalone use. If her team connects user feedback tools, a category whose examples are Intercom and Productboard, the command can pull raw data instead of relying on what she pastes in.